Kofi tries to make his MCP debugging tool listen on `0.0.0.0` so a test device on the lab network can reach it, and the bind is refused.

This is deliberate in the MCP Inspector (v2). The backend binds `127.0.0.1` by default and refuses to bind every interface, whether written `0.0.0.0`, `::` or an equivalent spelling, unless you opt in:

```
DANGEROUSLY_BIND_ALL_INTERFACES=true
```

Kofi has a narrower option. Binding one specific address, such as his machine's lab-network IP, is allowed without the opt-in, because it is a single deliberate exposure instead of all interfaces at once. Either way, anyone who can load the page can read the API token, and he must not combine a non-loopback bind with `DANGEROUSLY_OMIT_AUTH`.